An on-call helper for cloud engineers is wired to a hosted infrastructure service with hundreds of actions. The developer has two wishes: switch off one action entirely, and stop sending every remaining description to Claude up front.

Both switches exist in the MCP connector, the beta Messages API feature for remote Model Context Protocol (MCP) servers. Inside an `mcp_toolset`, each tool supports two booleans, set either for the whole set in `default_config` or per tool name in `configs`:

- `enabled` (default `true`) decides whether the tool is on.
- `defer_loading` (default `false`), when true, keeps the tool's description from being sent to the model initially. It is used with the tool search tool, which searches across large tool sets.

A deferred tool is still enabled, so the two wishes need different fields:

```json
{
  "type": "mcp_toolset",
  "mcp_server_name": "infra-mcp",
  "default_config": { "defer_loading": true },
  "configs": {
    "terminate_cluster": { "enabled": false }
  }
}
```